**We set up a few Managed Agents environments a while back and I've lost track of them. Can the Claude PHP SDK show me what exists, or look one up if I have its ID?**

Both lookups are available on `$client->beta->environments`. Use `list()` with no arguments to see the environments, and `retrieve()` with an environment ID to fetch one specific environment:

```php
// List environments
$environments = $client->beta->environments->list();

// Retrieve a specific environment
$env = $client->beta->environments->retrieve($environment->id);
```

An environment is the object a session points to through `environmentID` at creation. Its ID has the form `env_...`, the value found in `$environment->id` after `$client->beta->environments->create(...)`. Reach for `retrieve` when you stored that ID, and for `list` when you didn't.